After inheriting a hotel review summarizer, a developer finds a call named `CountTokens` just ahead of every request to Claude. The service runs on Amazon Bedrock (bedrock-runtime), and nobody left a comment explaining what the call is or whether it works with any model.

`CountTokens` is an API of Amazon Bedrock. It is the route by which Messages API token counting, the feature that measures a message's input tokens before it is sent, is offered on Amazon Bedrock (bedrock-runtime). The previous author was sizing each batch of reviews in advance.

Its coverage there is limited to Claude Opus 4.6, Claude Opus 4.5, Claude Sonnet 4.6 and Claude Haiku 4.5. The summarizer can keep the call as long as it uses one of those four. For other models on AWS, Messages API token counting is available on Amazon Bedrock and Claude Platform on AWS, which cover all models.